# Decision Guide: Choosing a DSR or Hold Response in `/legal-response`

The `/legal-response` skill in Anthropic's Legal Productivity Plugin sorts templated replies into categories and sub-categories. This guide covers data subject requests (DSRs) and discovery holds, also called litigation holds. It applies only after the skill's escalation check finds no trigger, because a trigger means that Claude should not generate a templated response.

**For a data subject request, six sub-categories are available.**
- If the aim is to confirm that the request arrived, use the acknowledgment of receipt.
- If the requester's identity needs confirming, use the identity verification request.
- If the request for access, deletion or correction is being met, use the fulfillment response.
- If only part is refused, use the partial denial with explanation.
- If all of it is refused, use the full denial with explanation.
- If more time is being taken, use the extension notification.

**For a discovery hold, there are four.**
- When custodians (those who need to preserve material) are first told, use the initial hold notice.
- When an existing hold is being restated, use the hold reminder or periodic reaffirmation.
- When the scope changes, use the hold modification.
- When the hold ends, use the hold release.

**Whichever is chosen, customization is mandatory.** The skill requires each templated response to carry the correct names, dates and reference numbers, along with the specific facts of the situation. It must reflect the applicable jurisdiction and regulation, state correct response deadlines based on when the inquiry was received, and end with an appropriate signature block and contact information.

The skill does not provide legal advice, and qualified legal professionals should review the result before it is sent.